A developer is investigating why Claude's web searches return poor results for his colleagues. He needs the queries, what came back, and the final answer.

Claude Desktop on third-party (3P) exports such content to the team's OpenTelemetry collector through categories in `otlpContentCapture`:

* `assistantResponses`: model response text, up to the content length limit
* `toolDetails`: tool input arguments, such as the web-search query string
* `toolContent`: tool output content, up to the content length limit; requires traces
* `rawApiBodies`: inference request and response bodies, up to the content length limit

His case calls for this value, with traces enabled:

```json
["toolDetails", "toolContent", "assistantResponses"]
```

Adding `rawApiBodies` wouldn't reveal Claude's reasoning, because Claude Code always redacts Claude's extended-thinking content from those bodies.